On release day, Rashid, an open-source maintainer, gives a contributor's Claude Code slash command a last read. He finds a leftover note to fix something later and realizes nobody has said where users should go with problems.

Both gaps appear in the pre-release checklist that the plugin-dev plugin's command-development skill includes in its marketplace-considerations reference. Its last two categories are Quality and Support:

```markdown
Quality:
- [ ] No TODO comments
- [ ] No debug code
- [ ] Performance acceptable
- [ ] Security reviewed
- [ ] Privacy considered

Support:
- [ ] README complete
- [ ] Troubleshooting guide
- [ ] Support contact provided
- [ ] Feedback mechanism
- [ ] License specified
```

Under Quality, the leftover note has to go along with any debug code, performance must be acceptable, security reviewed and privacy considered. Under Support, Rashid needs a complete README, a troubleshooting guide, a support contact, a way to send feedback and a stated license.